A developer at a travel startup, Kenji, is reading data about traffic that Anthropic flagged, and he comes across this small object:

```json
{"type": "refusal"}
```

He wonders whether it means every message in the case was turned down.

It does not say that much. In the Claude platform's beta Compliance API, `BetaComplianceReviewEnforcementAction` is an action that Anthropic took on the flagged traffic. Its one listed type is `BetaComplianceReviewRefusalAction`, marked by `type: "refusal"`, and it means that at least one listed message ended in a refusal. That could be a single message or several.

Kenji should also avoid hard-coding `"refusal"` as the only possibility. Anthropic's API reference warns that new types can appear, so his parser needs to accept a type that it doesn't know.